Price history for HDB flats, what lies near a home and how long a commute takes can all be checked with tools from ANJU, the Singapore property site at anjuspace.com. Comparing homes is also among the things those tools handle. Claude is taught to use them for these purposes by a marketplace plugin named ANJU Singapore Property Search.